Each retailer page that a price-comparison agent scrapes goes to Claude Haiku 5.5 in full; five turns later, a helper shortens it to the first few lines. The shortening comes too late.

Claude Haiku 5.5 has preserved thinking on the Claude API: each `thinking` block is checked against the messages that preceded it, as the client sent them. Trimming an old tool result changes those messages, which drops the later reasoning (`drop_block`) or fails the request (`error`).

Sizing belongs at ingestion, before the first request that carries the content. The agent truncates the scraped output as it leaves the tool, downscales product images when they are fetched, and counts the tokens of any spec-sheet document up front. From that first request on, the client leaves the content alone. Later reductions go through server-side context editing or server-side compaction.